**Q: No planning export. Does the Claude for Manufacturing production report still show output vs. plan?**

No, that comparison drops out. The daily-production-report skill in Anthropic's Claude for Manufacturing plugin usually reports output against plan by line, cell and product, with variances. Without a planning export, output against plan cannot be computed. The skill then tells Claude to report actual output and to say that plan comparison was unavailable. You still get what the plant produced, along with a plain statement that it could not be measured against the plan.